**I want every developer to get our team's MCP servers in Claude Code automatically. I'm torn on whether they should keep their personal ones too. Does that change how I set it up?**

It does. Claude Code has one pattern for each answer.

With **fixed deployment**, you list the MCP (Model Context Protocol) servers in a `managed-mcp.json` file. Every user gets those servers, and the servers users configure in Claude Code don't load.

With **provided servers**, you list servers under `managedMcpServers` in managed settings. Every user gets them and keeps their own as well. This pattern is for remote servers.

So choose `managed-mcp.json` if your list should replace what developers configure, and `managedMcpServers` if your remote servers should sit next to their personal ones.